**`No plugins yet` and `No marketplaces configured`**

Both symptoms in Claude Code mean that no marketplace is registered, so there is no plugin catalog to show. `No plugins yet` corresponds to an empty **Discover** tab in `/plugin`, and `No marketplaces configured` is printed by `claude plugin marketplace list`. Add the official marketplace from inside a session:

```text
/plugin marketplace add anthropics/claude-plugins-official
```

Once the add works, **Discover** lists that marketplace's plugins.